Although Anthropic operates the models, the subscription and billing for Claude Models on Google Cloud (Anthropic managed) are administered on Google's side. This follows from how the offering is divided: Anthropic runs the Claude API, and Google Cloud takes care of access and billing. A finance colleague asking where the company's subscription to this offering is managed should therefore be pointed to https://console.cloud.google.com/marketplace, the address of Google Cloud Marketplace.